**Troubleshooting: `sk-ant-` still turns up after a completed limited-sandbox migration**

*Applies to:* Claude Managed Agents (beta, header `managed-agents-2026-04-01`), sessions in a `limited` cloud sandbox.

**Symptom.** You finished migrating Claude API calls out of the sandbox and the last verification step came back clean. A later search of the repository that your sessions use still finds keys:

```bash
grep -rnE 'ANTHROPIC_API_KEY|sk-ant-' .
```

**Cause.** The closing check of the migration confirms two things: no sandbox code makes a call from your move list, and no API key owned by another organization remains. Keys that belong to the session's organization (the one that runs the session) or to one of its trusted organizations are outside that check. The migration leaves them where they were, so a pass does not show that the sandbox is key-free.

**Diagnosis.** Call the Claude API with each key from outside the sandbox, read the `anthropic-organization-id` response header, and compare it with the Organization ID in the Claude Console's organization settings. Never test a token that your code sends to a `/v1/claude_code/routines/` URL, because a valid request starts a run.

- The ID matches neither your organization nor a trusted one: the migration missed this key, so move its calls and remove it.
- The ID matches your organization or a trusted one: the match is expected, and the key belongs to the second job.

**Fix.** Clearing every Claude key takes two jobs, and the migration is only the first. Open the follow-up job and do both of its parts. Move the remaining calls made with your organization's or trusted organizations' keys out of the sandbox, then remove those keys, vault copies included.